**Three sentences to rewrite in a Claude cost-search summary**

Summaries of an eval-driven cost-reduction search for a Claude-powered app often contain claims that the method does not support. Each pair below shows a draft sentence and its repair. A mechanism is the predicted reason a change will save money, and a change is adopted only if it passes the quality-band, cost-margin and mechanism gates.

**Draft:** "The edit meant to remove duplicate lookups cut the bill, so we adopted it."
**Repair:** "The edit predicted fewer duplicate lookups. The bill dropped, but tool calls did not, so we rejected it."
The mechanism gate looks for the predicted effect in the measurements, here a lower tool-call count. A saving with another cause is an unexplained confound and will not survive contact with production.

**Draft:** "The second edit reduced tool calls as predicted. Cost was level, and we kept it because the theory held."
**Repair:** "The second edit showed its mechanism but tied on cost, so we rejected it."
A tie on cost means the edit didn't bite. The right mechanism without a saving is turned down just as a saving with the wrong mechanism is.

**Draft:** "Combining our three winning rounds gives the overall improvement."
**Repair:** "The overall improvement is the figure from the final joint confirm."
Every winner was picked on the same data that produced its score, and three such selections in sequence exaggerate the combined gain. The joint confirm is a pre-registered run of the complete model, prompt and effort configuration, and its number replaces the per-round selection scores in the headline.